**Q: Is there anything in the Claude marketplace for Astravue? We run our projects in it.**

Yes. The Astravue App has a listing in the Claude marketplace at claude.com/marketplace/plugins/astravue. Its tagline reads "Manage projects, tasks, and team workload in one place," and the page has an "Add to Claude" link that opens in a new tab. The listing describes the app as a way to reach your Astravue workspace from Claude, where you can search, create and update tasks, projects and spaces. It also publishes the names of tools the app supplies, such as `astravue_create_task` and `astravue_create_project`.